`azure` and `oauth_exchange` are both credential suppliers for a model gateway on a self-hosted Claude Managed Agents server, and they differ in who the token can name. A Microsoft Entra ID token from `azure` names the server's Azure identity and no person. A gateway that must know which person is calling needs `oauth_exchange`, where a callback that you build returns a signed assertion that the server exchanges for an access token. If `azure` fits, run a turn through the gateway under the identity that your servers will use before you rely on it.